`ephemeral_5m_input_tokens` and `ephemeral_1h_input_tokens` are the two keys of `cache_creation` in a Claude Managed Agents (beta) session's `usage`. They separate cache-creation tokens by the lifetime of the cache entry:

```json
"cache_creation": {
  "ephemeral_5m_input_tokens": 2000,
  "ephemeral_1h_input_tokens": 0
}
```

By default, cache entries have a 5-minute TTL (time to live). Turns that follow one another within that window benefit from cache reads, and cache reads reduce the per-token cost.